**Why a repeated request yields two tunnels**

Suppose a script posts the same tunnel-creation request to the Claude API twice. It ends up with two separate MCP (Model Context Protocol) tunnels, each holding a hostname of its own. This happens because every creation allocates a fresh hostname and provisions a tunnel, and the operation lacks idempotency. The endpoint in question is Create Tunnel, `POST /v1/tunnels`, in the research-preview Tunnels API (header `anthropic-beta: mcp-tunnels-2026-06-22`, subject to change with no deprecation period).